Two developers at an event agency are building different things. Marco wants a live call to sit inside his Vue dashboard next to an agenda panel. Hana has a deadline this week and is happy for the call to fill the whole page and look like ordinary Zoom.

The Zoom Meeting SDK for Web has a view option for each of them, as described in the Meeting SDK web reference of the Zoom plugin for Claude. Component View provides flexible, embeddable UI components, and its use cases are custom layouts and React/Vue integration. That matches Marco's dashboard. Client View provides the full-page Zoom meeting experience, and its use cases are quick integration and the standard Zoom UI. That matches Hana's situation. Marco picks Component View for control over layout, and Hana picks Client View for speed and the familiar interface.